**Q: When is Anthropic's webinar on using Claude for government cyber defense?**

A: Anthropic scheduled it for January 27, 2027, from 9:00 to 9:45 AM PT, which makes it a 45-minute session. The full title is "Best Practices for Government: Cyber Defense and Incident Response with Claude." Three featured speakers were listed, all from Anthropic: Michael Caracciolo (Marketing, Public Sector), Omkhar Arasaratnam (Member of Technical Staff, Product Engineering) and Lizzie Alvarado Ford (Technical Staff, Public Sector). The webinar was listed among the resources on claude.com.